One Claude API request can contain several rounds of searching followed by a single cited answer. The decision to search belongs to the model, such as `claude-opus-5-6`, which judges from the prompt. Running each search is the API's job, and the API feeds the results back so the cycle can continue. When the turn ends, the final response arrives with cited sources. This loop is what you get by adding the web search tool, `web_search`, to the request.